Just to see what happens, a developer on a weather-caption tool wants to plug the company's own encryption key into a Claude Platform workspace for an afternoon and unplug it before going home.

That experiment has no undo. A customer-managed key (CMEK) is an encryption key in the company's own key management service that encrypts its data. Attaching one is permanent and turns off some features, so check what's turned off first. On Claude Platform, if the key is later revoked or disabled after taking effect, requests can keep succeeding for up to an hour and then fail.

The data is encrypted without that step. When no key is attached, Anthropic encrypts it with an Anthropic-managed key. Both terms come from the Enterprise Frontier Safeguards (EFS, in beta) vocabulary. An afternoon may not even show the result, since a CMEK takes up to a day to take effect on a workspace already serving traffic.